**Prompt review: a legal research request for Claude Cowork**

*Submitted prompt*

```
Research this question and write it up.
```

*Comment 1: no research tool is named.* Adding "via Thomson Reuters" routes the search to authoritative content. The citations that come back are then verifiable, where otherwise they might only be plausible.

*Comment 2: no structure is given.* Readers of a legal memo expect a question presented, a short answer, a discussion and open issues. Spelling out those parts yields a draft that you edit and do not have to rewrite.

*Comment 3: citations are not required.* Asking for one on every proposition forces the memo to show its work, and an unsupported sentence becomes visible at a glance.

*Recommended replacement*

```
Research this question. Surface the relevant case law and regulatory guidance via Thomson Reuters and draft a research memo: question presented, short answer, the discussion grouped by authority, and a list of open issues. Cite every proposition to the source you relied on.
```

*Two further improvements.* First, append this phrase so that you know where to look first during review:

```
flag anything you're not confident about
```

Second, supply an example. The working folder is the local folder selected in the Claude desktop app, which Claude reads from and writes the memo to. Drop a memo you like into it, and Claude matches that memo's structure, citation style and voice.